**Why Claude Code doesn't retry after a gateway spend cap**

A user who hits the operator's spend cap on a Claude apps gateway sees `spend limit reached` in the Claude Code terminal with no retry attempts beforehand. The reason lies in the gateway's reply. Every request it blocks for the cap comes back as a `429` response, and the gateway tags each of those responses with `x-should-retry: false`.